The email about changes to registered domains is a notice that Claude for Government added in release 2026.09.24.1. It goes to a tenant's admins when Anthropic staff change the tenant's registered domains. The message lists the domains as they were before the change and as they are after it.